**Which model performs Claude Security scans**

The scans that Claude Security runs use Claude Mythos 5.2, as of the claude.com changelog entry in which Anthropic announced that model alongside Claude Fable 5.2. The two names refer to the same model. Mythos 5.2 is the name under which it is provided to cyber and life sciences organizations in Anthropic's verification programs.